Detecting that Claude has declined a request comes down to knowing what to look for and at what point to expect it. The Claude API settles both: there is a defined set of fields to read, and the moment of arrival is documented. The thing being detected is a refusal response, and Claude Platform lists its fields and timing in the reference topic called Refusal responses.